**Which workloads is Claude's advisor tool designed for?**

*I run a coding agent where most turns are routine edits and test runs. Would the advisor tool help, or is it meant for something else?*

Your case matches its target pattern. The Claude API advisor tool (beta) lets a lower-cost executor model consult a higher-intelligence advisor model mid-generation, and it suits long-horizon agentic work: coding agents, computer use and multistep research pipelines. What these share is that most turns are mechanical while an excellent plan is crucial. The payoff is quality close to what the advisor model would reach working alone, with the bulk of the tokens generated at the executor model's rates. Results depend on the task, so evaluate the pairing on your own agent's workload.